Procurement staff at a furniture manufacturer sometimes upload a single vendor agreement and sometimes sixty. The developer wants one assistant that reads small requests itself and spreads big ones across many parallel readers.

Dynamic workflows in Claude Managed Agents (beta, header `managed-agents-2026-04-01`) handle the big case: the agent writes a program that runs many agents in the background, called a workflow run, and merges their findings. The system prompt tells it when a run is warranted. With the Python SDK:

```python
agent = client.beta.agents.create(
    name="Contract Reviewer",
    model="claude-opus-5-6",
    system="You review contracts. When you're asked to review more than a few contracts, start a workflow run that reads them in parallel and combines the findings. Review one or two contracts yourself, without a run.",
    tools=[
        {
            "type": "agent_toolset_20260401",
            "configs": [
                {"name": "web_search", "enabled": False},
                {"name": "web_fetch", "enabled": False},
            ],
        },
    ],
    multiagent={"type": "multiagent_20261001", "workflows": {"type": "enabled"}},
)
```

Web search and web fetch are switched off since contract review makes no use of the web. The `multiagent_20261001` type is unavailable on Amazon Bedrock.